"Paid social return: 3.4x" looks like a solid metric, but if it was derived by assuming every new customer that month came from paid social, it is a guess dressed up as a measurement. Owners reallocate budget on figures like that. The gotchas file of the growth-pulse skill, part of Anthropic's small-business plugin, uses this line as its bad example of invented attribution and directs Claude not to assign untraceable revenue to a campaign.